**Question from a developer:** I was told Claude Code is outside file checks, yet our security server logged a check when it wrote a document into my Claude project. How can both be true?

**Answer:** The project write is covered even though the product isn't. Under file checks (beta, Claude Enterprise), Claude Code and Cowork as products aren't checked, or aren't always checked. Project documents are a separate case: when Claude Code or Cowork on a member's computer writes one while signed in with that member's account, your AI security server can allow or deny it, just as it can for a project document that the member saves. The new version of projects is an exception and isn't checked, or isn't always checked.